Picture a Claude API application whose timing logs show that most of each task goes to queues and rate-limit retries. Trimming the model's output would leave that portion alone, because those seconds pass outside the model. A sound idea aimed at the wrong part of the wait brings little, and a different change is needed, one that targets where the time sits. Matching the latency lever to the measured location of the delay is why `/claude-api latency-optimize` may name an option the user did not ask about.